**Three vendors, three orders of work before accepting the ZDR terms**

Each vendor below is on Claude Platform and has customers ("end customers") who apply to Anthropic for zero data retention (ZDR) on Covered Models. All three face the same mechanism: accepting the Platform Zero Data Retention terms switches on ZDR access to the covered models in each workspace without 30-day retention, the Default Workspace included, so unapproved end customers would get ZDR there.

Separating traffic means creating and testing one workspace with ZDR for customers Anthropic approved and one with 30-day retention for the rest. A customer awaiting approval has all requests to covered models sent through the second.

**Vendor one has no later date for any model.** It separates all traffic to covered models, then accepts.

**Vendor two uses a single model, and Anthropic gave it a later date for that model.** It may accept first, which is how it gets to use the model with ZDR before the date. It must still separate that model's traffic by the date.

**Vendor three uses a model with a later date and another covered model without one.** The extension applies to the first model alone. Traffic to the other model has to be separated before acceptance, and the first model's traffic by its date.

Acceptance itself looks the same for all three. An admin accepts the **Platform Zero Data Retention terms** in the Verification Portal. Having accepted the Enterprise Frontier Safeguards terms is no substitute. If the terms aren't shown, the vendor asks its account team. Afterward the vendor checks that access is on and moves no end customer's traffic until step 6, the last step, which follows that customer's approval.